**Will risk detection scan our whole session history?**

*We have half a year of sessions across a dozen agents in self-hosted Claude Managed Agents. I assume the first run goes through all of it, maybe in parallel?*

It covers much less than that. A check reviews only sessions from the last 28 days, and only for the agents that an administrator selected. Very large sessions are skipped. Your older sessions, and those of unselected agents, fall outside every check.

Checks don't run in parallel either, since one check runs at a time. The first one starts when an administrator turns on risk detection. After that a check runs daily, by default at 6:00 AM UTC.